Claude Opus 4.7 supports the computer use tool (screenshot, mouse and keyboard control of a desktop) in beta, only through the `computer_20251124` tool version. Every request needs the `computer-use-2025-11-24` beta header, which the Python SDK takes in the beta namespace:

```python
betas=["computer-use-2025-11-24"]
```

The model is listed on the Claude API, Claude Models on Google Cloud (Anthropic managed and Google managed), Microsoft Foundry (hosted on Anthropic), Amazon Bedrock, Amazon Bedrock (bedrock-runtime) and Claude Platform on AWS. Microsoft Foundry (hosted on Azure) does not list it.